A new research technician has a folder of protocols, notes and draft figures and is about to paste all of it into an AI chat to see what happens. He has not thought about what role he wants the AI to play or which files belong in the conversation.

"Lay the groundwork," the opening part of the Claude Academy course AI Fluency for Scientists (beta), is meant for this moment. Its advice is to make a plan before giving an AI your work. The plan covers two questions: how you will collaborate with the AI, and what data you feel comfortable sharing with it. After finishing this part, the technician will understand different approaches to collaborating with AI and will have his own rules for what he wants to share.